**Q: Our calendar MCP server has a pile of tools, and my scheduling bot only needs to search and create events. How do I turn on just those two through the Claude Messages API?**

Build an allowlist: switch everything off by default, then switch on the tools you want. In the MCP connector (beta), which connects the Messages API to remote Model Context Protocol servers, this happens in the `mcp_toolset` entry of the `tools` array:

```json
{
  "type": "mcp_toolset",
  "mcp_server_name": "google-calendar-mcp",
  "default_config": {
    "enabled": false
  },
  "configs": {
    "search_events": {
      "enabled": true
    },
    "create_event": {
      "enabled": true
    }
  }
}
```

`default_config` applies to all of the server's tools, while `configs` holds per-tool overrides that take precedence. The `"enabled": false` default is what makes this an allowlist, because tools are otherwise enabled by default.